Two peaks in a numeric column suggest two distinct populations, a shape called bimodal. Revenue and session duration commonly have a long tail of high values (skewed right), while a long tail of low values (skewed left) is less common. User activity often follows a power law, with few very large values and many small ones. Roughly equal frequency across the range is uniform and often means synthetic or random data, and a bell shape with close mean and median is normal. These six shapes come from the `/explore-data` skill in the data analyst plugin of Anthropic's knowledge-work-plugins repository.